**Keeping an area-specific rule out of unrelated work in Claude Code**

Suppose every new API endpoint needs an entry in `openapi.yaml`, a requirement that means nothing when Claude is editing other parts of the project. Claude Code can load such an instruction only when Claude is actually working in the API code. To get that behavior, write the rule in a Markdown file under `.claude/rules/` and list a glob pattern under `paths:` in the frontmatter. Saved as `.claude/rules/api.md`, this example applies to `.ts` files below `src/api/`:

```markdown
---
paths:
  - "src/api/**/*.ts"
---
- Every new endpoint needs an entry in openapi.yaml, CI fails without it
```